**Which tools does the Military and Veteran Family Assistant expose to Claude?**

There are three. A tool here is a named function that a connector makes available for Claude to call, and the Claude marketplace listing for the Military and Veteran Family Assistant names these:

- `get_program`
- `search_programs`
- `start_here`

The connector as a whole only looks things up. It gives Claude a reviewed list of programs for military and veteran families and points users to where to start and how to reach each program. It is currently in pilot, is free and needs no sign-in.